**Matching each tool result to its request**

For the conversation to remain valid on the following request to Claude, each tool result has to identify the tool request it responds to. Claude's requests are `tool_use` blocks, and each has an `id`. The example Kotlin Model Context Protocol (MCP) client, using protocol version 2025-11-25, reads that value with `toolUse.id()` and hands it to the builder method `toolUseId`. The resulting `ToolResultBlockParam` becomes message content through `ContentBlockParam.ofToolResult`.

```kotlin
ContentBlockParam.ofToolResult(
    ToolResultBlockParam.builder()
        .toolUseId(toolUse.id())
        .content(result.content.filterIsInstance<TextContent>().joinToString("\n") { it.text })
        .build(),
)
```